**Preserved thinking and the tool that audits it**

On the Claude API, preserved thinking ties each `thinking` block to everything that came before it. The block remains valid only as long as the `system` prompt, the `tools`, and the earlier messages are unchanged. This leading material is called the prefix, and application code that rewrites any of it between turns invalidates the block.

The `claude-api` skill, an open-source Agent Skill bundled with Claude Code, has a subcommand for locating and repairing such edits. Open the repository that builds your requests and run:

```text
/claude-api preserved-thinking-migration
```

The work proceeds in five steps, named Scope, Find, Measure, Fix, and Report. The first two establish whether a problem exists and where it lives.

Scope checks whether the integration is affected at all. It then sends three test requests, whose purpose is to confirm that the API reports an edit made on purpose.

Find works from your own traffic. The skill captures a few of your multi-turn sessions and diffs each request against the one that follows it, then lists every place where your code edits the prefix.

Measure and Fix follow, counting the lost blocks and removing their causes. Report closes the run with a summary that gives each cause, the change made for it, and the counts before and after.